**Organization policy can block taking a workspace off your bucket**

Two organization policy requirements stop a workspace that keeps Sealed Safety Data from detaching its Amazon S3 bucket in Enterprise Frontier Safeguards (EFS), a Claude Platform beta: a rule that storage must be customer-owned, and a rule that Anthropic Human Review must be off. Either one is enough to block an Admin API workspace update carrying these `inference_data_privacy` values:

```python
{
    "safeguards_storage": {"type": "internal"},
    "human_review": {"type": "enabled"},
}
```

Edit the policy before sending the update. Otherwise Anthropic refuses it with `workspace_policy_violation`.